**Using a new bundle to narrow a Claude Tag credential first**

A new bundle lets a Claude Tag admin narrow a custom connector's credential before any channel can use it. A connector in a bundle applies in the places where the bundle applies, so the order of steps matters. Add the connector to the new bundle, select **Edit** from the menu on the connector's row under **What's in it**, narrow the credential, and add the bundle's places last.